Lukas, a firmware developer, has a Claude Code hook, a step that Claude Code runs for him during a session, that compiles his project and takes several minutes. In a session run by a host application, the long silence gets the turn ended as hung. He has considered trimming the build to avoid it.

Claude Code 2.1.323 (November 12, 2026) addressed the silence. It added a progress heartbeat every 30 seconds while hooks run long in `claude -p` and SDK sessions, so that a host such as Claude Desktop won't end the turn as hung.

The benefit depends on the host's version: it applies once the host includes 2.1.323. Lukas keeps the full build in his hook and retests in Claude Desktop after a release that includes that version.